A wedding caterer named Elena has a menu, a staffing table, and a day-of schedule scattered across three chats with Claude. She keeps scrolling through old conversations to find the right version, and she'd like all three in one place but still separated.

A doc in Claude Docs fits this. A doc is a rich-text document saved to her Claude account. It can include headings, tables, and other formatting, and it can have more than one tab, like the sections of a notebook, so the menu, staffing table, and schedule can each get a tab.

Finding it later doesn't depend on remembering which chat produced it. Every doc Elena creates is saved in the Artifacts tab, so she can find it again from any conversation. Claude Docs is offered on Free, Pro, Max, Ultra, Team, and Enterprise plans.